**When the "Chat" and "Cowork" options are missing**

If the message box in Claude has stopped showing "Chat" and "Cowork" options, chat and Claude Cowork have been combined for you, which is known as the new Claude experience. Expect that some project steps may not match what you see on screen. This combined experience comes with Pro, Max, and Ultra plans; for Team and Enterprise plans it depends on Chat and Cowork unified being on.